# Local or cloud: where a Claude Cowork session runs

Claude Cowork carries out multi-step tasks from a description of the outcome you want. On accounts with the legacy layout, where **Chat** and **Cowork** are separate options in the message box, a session may be local or in the cloud. The two behave differently once you step away.

**A local session depends on your computer.** Claude Desktop has to stay open from the start of the task to its end. Closing the app, or letting the computer go to sleep, may end the session partway through. Running tasks on your machine also requires a workspace, and the message "Setting up Claude's workspace..." tells you that Claude Desktop is downloading it.

**A cloud session continues in the background.** You can open it from any device to see how far it has progressed.

Use these questions to decide:

- *Can you keep Claude Desktop open and the computer awake until the work is done?* If so, a local session can run to completion.
- *Do you expect to close the app or check progress from another device?* A cloud session suits that, because it keeps running.
- *Are you on a Team or Enterprise plan and want to use Cowork on the web or mobile?* You need **Cowork in the cloud**. Enterprise plans have it off by default, and while it is off for you, the **Chat** and **Cowork** options are hidden in those message boxes.